**Is there a preflight you'd recommend before the first run of a new Claude Managed Agents setup? Or will a well-written prompt carry it?**

A good prompt can't make up for a missing resource. A Claude Managed Agents session with a clear ask but a missing tool, credential, data mount or context discovers the gap mid-run, then flails and gives up. Reconcile the task against the configuration before you create the session:

- Every action in the task maps to a configured tool or MCP server.
- Every MCP server has a credential in a vault.
- Every referenced file or host is mounted or reachable.

For a task like "read the sales spreadsheet and file a ticket for each anomaly", confirm that the spreadsheet is mounted, that some tool or MCP server can file tickets, and that any such MCP server has its vault credential.